The cleanup script at a wine importer wipes everything an application left behind before any retry: stored secrets, data folders, all of it. A developer is about to aim it at the service linking Claude to the inventory database.

For a Claude Enterprise MCP tunnel, two items must survive a setup rerun:

* **Helm and Argo CD:** the `mcp-tunnel` Secret (or the Secret under your install's own name, if you chose another).
* **Docker Compose:** the `data/` directory in the deployment directory.

Either one can hold a certificate authority (CA) that is already on the tunnel, and setup keeps a CA that it finds there. Exclude them from the script, whether the rerun uses the same setup token or a new one. Running `helm uninstall mcp-tunnel -n mcp-tunnel` after a failed first install keeps that Secret. For research preview tunnels, these instructions need release 3.0.0 or later.